**I assumed every Claude admin key has whatever permissions someone ticked when making it. True for both prefixes?**

Only for one. A key beginning `sk-ant-api01-` is an Enterprise Admin API key, and it carries the scopes selected at creation. When all of those scopes are Compliance API scopes, the key is also called a Compliance Access Key.

A key beginning `sk-ant-admin01-` is a Console Admin API key, and it has no selectable scopes. What it can reach in the Compliance API depends on when it was created. It gets `read:compliance_activities` for the Activity Feed if it was made while the Compliance API was on for the organization, and it reaches Safety Cases and Safety Notices if it was made while the Safety Cases API was available. It never gains more Compliance API scopes afterward.